Without Legacy Zero Data Retention (ZDR), a company that has or needs a Business Associate Agreement (BAA) puts its protected health information (PHI) workloads in their own Claude Platform organization and enables HIPAA readiness there. A different organization, one whose workspaces are all free of PHI, is the place to run Enterprise Frontier Safeguards (EFS), which is in beta.